A robotics company is retiring an old Terraform project. One block in it manages Claude's settings for the whole Slack workspace, and the engineer doing the cleanup worries that destroying it will disconnect the workspace or reset what was configured.

For the workspace resource, that worry is unfounded. Destroying an `anthropic_beta_claude_tag_slack_workspace` resource from Anthropic's Terraform provider keeps both the workspace and its Claude Tag settings.

Channel resources are different, so he should check the project for them before destroying anything. Destroying an `anthropic_beta_claude_tag_slack_channel` resource removes that channel from Claude Tag and permanently deletes its settings, sessions and memory. Both resource types work through the Claude Tag API, which is in beta and available to Claude Enterprise organizations only.